**Questions and answers about Uber Eats for Claude**

**Which tools does the Uber Eats plugin list?**
There are two. The Claude marketplace entry for Uber Eats shows `search` and `publish_analytics` in its tool list, in that order.

**What can a person look for with it?**
According to its marketplace listing, the Uber Eats plugin lets a user search and browse two kinds of things, restaurants and dishes. The description frames this around location, speaking of restaurants and dishes "near you," and the stated aim is to help the user find a meal.

**Does the listing mention delivery?**
It does. The description opens with food delivery to the user's doorstep, and it says that the food comes from thousands of restaurants.

**Are the restaurants local ones or national ones?**
The listing claims both, describing its range as "local and national restaurants."

**How does the plugin describe itself in one line?**
Its tagline is "Explore restaurants and dishes," shown directly beneath the Uber Eats name.

**Where is it listed, and can it be added to Claude?**
Uber Eats appears among the plugins in the Claude marketplace, at claude.com/marketplace/plugins/uber-eats. It can be added to Claude, and the page provides a link labeled "Add to Claude" that opens in a new tab.